**Q: I saw Anthropic's January 2027 government webinar and assumed it only applies to departments on AWS. We use Microsoft, so should I skip it?**

That assumption is mistaken. Anthropic described its January 20, 2027 webinar, "Best Practices for Government: Expanding Claude Across Your Department", as covering three cloud platforms: Amazon Bedrock, Google Cloud's Agent Platform, and Microsoft Foundry. A department on Microsoft Foundry therefore falls within its stated scope. Anthropic called the session a practical walkthrough of a path that starts at a first test and ends at a managed rollout, and the two products it named for that rollout were Claude Code and Claude Desktop. One agenda item was specific to AWS, namely how Claude Managed Agents can run in an AWS environment.